**My Claude Code plugin writes a small state file next to its scripts, under `${CLAUDE_PLUGIN_ROOT}`. Any reason not to?**

Yes, move it. `${CLAUDE_PLUGIN_ROOT}` is the plugin's install directory, and that location isn't stable: every version of the plugin gets a cache directory of its own, so an update makes the variable point to a different path. State shouldn't be written there.

Use `${CLAUDE_PLUGIN_ROOT}` to reach files that ship with the plugin, such as `${CLAUDE_PLUGIN_ROOT}/server.js`. For content that needs to outlast an update, such as caches, Claude Code provides `${CLAUDE_PLUGIN_DATA}`, a separate directory that survives updates.